EFS setup and customer onboarding take place in the PHI-free organization when a company separates protected health information (PHI) from Enterprise Frontier Safeguards (EFS) on Claude Platform. Accepting the terms comes before both. Getting that second organization depends on what is available to you. Ask your Anthropic account team if no organization for customer use is offered, and otherwise create or link it in the Verification Portal.